Wrapping the Zoom SDK for C#/.NET with P/Invoke means marshaling callbacks and delegates by hand, pinning objects manually for the GC, struggling with complex C++ objects and going without `std::function` patterns. That is the assessment of "SDK Wrappers and GUI Integration", a guide in the Zoom plugin of Anthropic's knowledge-work-plugins repository. The alternative it favors bridges callbacks automatically, manages object lifetime automatically, supports complex C++ objects natively and handles `std::function` through `std::bind`; that alternative is C++/CLI.